An agent calls a custom tool, no result comes back, and the session makes no further progress. On a self-hosted sandbox in Claude Managed Agents, a beta feature, you can recognize this failure by reading two values on the session. Its status is `idle`, and its stop reason, the value that records why the session stopped, is `requires_action`. Check for both values whenever a custom tool call appears to be stuck.